With the conference over, its organizers want the attendee app for iOS cut off from Claude. A colleague registered it months ago, and nobody remembers under which workspace.

The app uses App Attest, so its registration is an app integration in the Claude Console, and revoking it stops the app:

1. Open the App integrations page (`platform.claude.com/keys/app-integrations`).
2. Find the integration. The list covers every workspace in the organization, and the **Workspace** column shows where each one belongs. The **Workspace** filter narrows the list to one workspace.
3. At the end of the row, open the **More actions** menu (three dots), select **Revoke**, and confirm.

Check the row carefully first. Revocation is permanent, covers every bundle ID in the integration, revokes outstanding tokens, and prevents devices from requesting new ones.